**Q: Steps for using our own TLS cert with a Claude Enterprise MCP tunnel on Docker Compose? Which hostnames go on it?**

1. In your certificate system, create a self-signed root certificate authority (CA) that meets the tunnel's CA certificate requirements, saved as `ca.crt`.
2. Issue `tls.crt` and `tls.key` directly from that CA, meeting the server certificate requirements. Name either the wildcard `*.<your-tunnel-domain>` or each route's hostname, such as `docs.abc123.tunnel.anthropic.com`. The domain is on the tunnel's page.
3. Add the CA to the tunnel with an Owner.
4. Check the server certificate, and continue only if it passes.
5. Delete the `setup` service from `docker-compose.yaml`.
6. From the deployment directory, give the files to the proxy:

```bash
sudo install -m 0600 -o 65532 -g 65532 /path/to/tls.crt /path/to/tls.key data/
```